**Message-based commerce in Latin America and the Zapia assistant**

Messaging apps are central to daily life and trade in Latin America. Anthropic's customer case study on Zapia states that over 70% of consumer transactions in the region involve WhatsApp. Buyers write to sellers directly, ask questions and negotiate the purchase in the chat. The arrangement is convenient, but it creates inefficiencies, because businesses struggle to keep up with the volume of messages they receive.

BrainLogic, a startup building GenAI-first products (products designed around generative AI) for Latin Americans, launched Zapia to streamline these exchanges. Zapia is an AI assistant that runs on Claude, Anthropic's model family, through Google Cloud. Consumers reach it in messaging apps like WhatsApp, where it holds natural, localized conversations tailored to their country and region. It helps them discover products, get recommendations, make purchases and receive support.

Two capabilities show how the assistant fits the habit of buying by chat. The first is shopping itself. A user asks a question about a product in natural language, and Claude analyzes the query, accesses product databases and returns personalized recommendations. Zapia can then guide the user through the purchase, answering questions and facilitating the transaction directly in the messaging app.

The second is local business search. BrainLogic maintains a database of millions of WhatsApp numbers belonging to Latin American businesses. When someone asks Zapia for a nearby business or service, Claude uses that database to connect the person with it directly.